When a Code of Conduct incident is reported in the Model Context Protocol (MCP) community, it first gets triage and a response, and it goes up to Core Maintainers if it is serious or complex. The actions taken are documented while the details of the incident stay confidential. The people responsible for this are Community Moderators, who also watch channels like GitHub Discussions and Discord and coordinate among themselves for consistent enforcement. The MCP Contributor Ladder (SEP-2148, 2026-01-15, Final) assigns them these tasks.